**Who turns on Claude Code fast mode for an organization, and where**

Making fast mode (faster Claude Code responses for a higher price per token) available to an organization takes a different role and a different page depending on the product. For a Team or Enterprise organization on Claude AI, the job belongs to an Owner, who goes to claude.ai/admin-settings/claude-code, the page labeled Organization settings > Claude Code. If the organization is an API customer using the Claude Console, an admin handles it instead, under Capabilities > Claude Code.